A user profile that looks clear can still be under an open restriction or ban from Anthropic on one platform. There, the end customer's profile sometimes shows the open action and sometimes shows `enforcement_status` as `unrestricted` with no entries in `enforcement_actions`. Code that monitors enforcement shouldn't depend on those two fields in that environment, which is Claude Platform on AWS.